At a media agency, signed agreements sit in Box, deal discussions happen in Slack, and email runs through Microsoft 365. The legal team's coordinator, Rosa, asks whether their new AI assistant for legal work can be linked to these services.

It can. Anthropic's Legal Productivity Plugin, in the GitHub repository anthropics/knowledge-work-plugins, works best when connected to a team's existing tools via MCP, the method it uses to link to outside services through servers. Its pre-configured servers include Slack, Box, Egnyte, Atlassian and Microsoft 365, so all three of Rosa's services are among them.

Connecting tools is the third step of the plugin's quick start, after installing it and configuring the playbook of standard positions. For any tool beyond those five, Rosa can check the plugin's `CONNECTORS.md` file, which gives the full list of supported categories and options.